`individual` is the type that marks a sign-in connection, the lasting link made by signing in with Claude (beta), in the **Linked customers** section of an OAuth app's **Overview** tab in the Claude Console. That section lists active connections of every type, and an `individual` row doesn't name its user. The **User events** tab supplies the match: each sign-in from the last 28 days shows its **Connection ID** if it has one, and with the `openid` scope, **Identity** shows the user's `sub` from the ID token claims. Viewing requires the Admin role.